**Telling that a plugin marketplace belongs to the organization**

Results from `GET /v1/organizations/plugin_marketplaces` mix a Claude Enterprise organization's own plugin marketplaces with members' personal ones. An entry is the organization's when it contains this object:

```json
"owner": {"type": "organization"}
```

Anthropic's example marketplace `engineering-tools` is such an entry. Its `default_installation_preference`, the organization-wide setting given to every Plugin in it that has no setting of its own, is `auto_install`. The Plugins API's List Plugin Marketplaces endpoint carries this ownership information in `owner`.